Claude Code improved engineering productivity at bunq, Europe's second-largest neobank, according to Anthropic's bunq customer story. With Claude Code, new developers at the bank contributed meaningful code in 16 hours instead of 40. The story describes this as a 60% reduction that accelerates product delivery across the organization.